**Hosted browser credentials and session recordings**

A hosted browser provider's API key and the session's connection URL both need protecting when you use the beta browser toolset in the Claude Python or TypeScript SDK. The connection URL can itself contain a key. Keep both values out of logs, tool results, and error text. Where the provider records sessions, the recording is another copy of everything Claude saw and typed, and the provider's retention terms apply to it.